A developer at an online tutoring company has been asked to let a tutor put slides in front of students during a browser video session. She assumes one feature covers it all and wonders where to begin.

The screen-share guide for the Zoom Video SDK for Web, included in the partner-built Zoom plugin in Anthropic's knowledge-work-plugins repository, splits the job into two distinct operations. Sending means sharing your own screen to others, and it uses `startShareScreen`. Receiving means viewing a screen that someone else has shared, and it uses either `startShareView` or `attachShareView`.

For her app, the tutor's side needs the sending call and the students' side needs a receiving call:

```javascript
// Sending
await stream.startShareScreen(shareCanvas);

// Receiving
const element = await stream.attachShareView(userId);
```

Here `stream` is the media stream, obtained with `client.getMediaStream()`.